**A contract under a different governing law**

An analysis built for one jurisdiction may not carry over to another, because legal rules and their enforceability differ materially from place to place. A team's playbook positions are tied to whatever jurisdiction appears under `Governing law and venue` in the commercial-legal plugin's CLAUDE.md file. If a vendor deal involves some other governing law, or raises a choice-of-law question, the review memo should carry a flag saying so. Claude receives that instruction from the `vendor-agreement-review` skill in Anthropic's claude-for-legal repository.